**Q: I thought Claude Approvals put a check on every pull request. I opened mine as a draft and there's nothing in the checks list. Is it broken?**

Not necessarily, because a pull request can have no **Claude Approvals** check at all. Approvals adds the check to the pull requests that it evaluates, and being a draft is one reason a pull request can go without it. That fits your case, though draft status is one example and not the only possible cause. When the check does exist, you'll find it under the name **Claude Approvals** in the list of checks at the bottom of the GitHub **Conversation** tab, with the approval status shown beside the name.